**Parallel research with Claude Code subagents**

Parallel research is a Claude Code pattern in which several subagents, each with its own context window, work simultaneously on independent investigations. Every subagent explores its area separately, and Claude then synthesizes the findings. For example:

```text
Research the authentication, database, and API modules in parallel using separate subagents
```

The pattern has costs. Results return to the main conversation, so many subagents sending back detailed results can consume significant context. Each subagent also spends its own tokens while running.